# Decision guide: authenticating Claude Code to a remote MCP server

Match the server's setup to one of these cases.

**The server uses standard OAuth.** Discovery is automatic. Claude Code looks for RFC 9728 Protected Resource Metadata at `/.well-known/oauth-protected-resource`, then falls back to RFC 8414 authorization server metadata at `/.well-known/oauth-authorization-server`. If you built the server yourself and it returns a `WWW-Authenticate` header pointing to its authorization server, it gets the same treatment.

**The server needs headers generated at connection time.** Kerberos, short-lived tokens, and internal SSO fit `headersHelper`, a command whose output Claude Code merges into the headers it sends. Its values override static `headers` of the same name. Point it at a script:

```json
{
  "type": "http",
  "url": "https://mcp.internal.example.com",
  "headersHelper": "/opt/bin/get-mcp-auth-headers.sh"
}
```

An inline command also works, where `get-token` represents your token command:

```json
"headersHelper": "echo '{\"Authorization\": \"Bearer '\"$(get-token)\"'\"}'"
```

**The server uses OAuth behind a proxy that requires its own header.** Combine the two on Claude Code v2.1.299 or later. Pass the proxy's header, such as `X-API-Key`, under the name the proxy reads, using `--header`, `headers`, or a `headersHelper`. Then run `claude mcp login <name>` in your shell. Leave `Authorization` out of the configured headers, because Claude Code would use it as the credential and skip OAuth for that server. For a server supplied by managed MCP or a plugin, the administrator or plugin author adds the header.

**A plugin's server needs a `${user_config.*}` value in a header.** Choose the `headers` field, which accepts `${user_config.KEY}` and isn't shell-parsed. A plugin's `headersHelper` runs through a shell and can't reference the value, and Claude Code flags such a server as misconfigured. Substitution there happened only before v2.1.207. A helper script can read the value from a config file instead.